Suppose a developer on a JDK earlier than 25 copies an Anthropic Java SDK example and finds `IO.println(...)` and no class declaration. The fix is to print with `System.out.println(...)` and to wrap the body in a class with `public static void main(String[] args)`, leaving the API calls untouched. The unfamiliar style comes from the format Anthropic uses for these examples: JDK 25 compact source files, with a bare `void main()` entry point.

```java
public class Example {
    public static void main(String[] args) {
        System.out.println("Hello");
    }
}
```